# Decision guide: can your lab use Claude Science?

Anthropic announced the beta of Claude Science on June 30, 2026, presenting the new research app as a workbench for scientists. Four questions help a lab check its setup against the beta as it was announced.

**Which operating system do you run?** The beta is offered on macOS and Linux. Those are the only two platforms that Anthropic listed.

**Which plan are you on?**

| Plan | In the beta | Stated extra step |
|---|---|---|
| Pro | Yes | None stated |
| Max | Yes | None stated |
| Team | Yes | An admin has to enable it |
| Enterprise | Yes | An admin has to enable it |

Researchers on Team or Enterprise should start by asking their admin to enable the app.

**Where does your lab run heavy computation?** Claude Science sends large analysis jobs to compute that the lab already uses, and Anthropic names two options. A lab with its own HPC (high-performance computing) cluster can have jobs submitted there over SSH, the Secure Shell protocol for remote connections. A researcher with a Modal account can have jobs submitted to that account.

**What happens when an analysis is large?** Anthropic describes three actions by Claude inside Claude Science. It drafts a plan for the analysis, it asks before it reaches new resources, and it submits the job to the cluster or the Modal account. Users should expect to be asked when the work calls for a new resource.